**In `claude-haiku-4-5-20251001`, which order do the date digits go in? And will Claude Opus 4.7 have digits like that too?**

Year, month, day. The eight digits are a snapshot date written as `YYYYMMDD`, so `20251001` reads as October 1, 2025. On the Claude API the date follows the minor version:

```text
claude-{name}-{major}-{minor}-{YYYYMMDD}
```

For Claude Haiku 4.5, the name is `haiku`, the major version is `4`, the minor version is `5`, and the date comes last.

Claude Opus 4.7 has no such digits. Dated IDs belong only to models that precede the Claude 4.6 generation. From that generation on, IDs are dateless, and Claude Opus 4.7 is simply `claude-opus-4-7`.